**Generic retry logic doesn't belong around a customer token refresh**

Many services wrap outbound HTTP calls in automatic retries, but doing that to a Linked billing token refresh can cost you the customer: a replaced refresh token that arrives late ends the link. Anthropic's Python sample for the Claude Platform OAuth beta therefore permits one repeat per call, identical to the first request, and only while no more than 4 seconds have elapsed. After a 10-second read timeout that window is already closed, so the function raises `RefreshOnHoldError` immediately. The limit is set by this constant:

```python
SECOND_REQUEST_DEADLINE_SECONDS = 4  # keep this under the 10-second read timeout
```